**How can I tell that a plugin's skill was picked up?**

*Claude Agent SDK. Need to verify a plugin skill loaded before I rely on it. Where do I look?*

Look at the `skills` list in the init message, the system message with subtype `init`. Your skill should be there, and it should carry the correct namespace, since plugin skills are namespaced with the name of their plugin. In TypeScript:

```typescript
import { query } from "@anthropic-ai/claude-agent-sdk";

for await (const message of query({
  prompt: "Hello",
  options: { plugins: [{ type: "local", path: "./my-plugin" }] }
})) {
  if (message.type === "system" && message.subtype === "init") {
    console.log("Available skills:", message.skills);
  }
}
```

In Python, read `message.data.get('skills')` from the `SystemMessage` whose `subtype` is `"init"`. When the skill is absent, check that it has a `SKILL.md` in its own subdirectory under `skills/`.